Setting up Claude for a robotics lab's engineering channels, a developer tries to attach a firmware repository to a Claude Tag Bundle and gets `403` with `remote_sessions_not_enabled`. The message follows this pattern, where the braces mark the part that varies:

```text
adding {repositories, Plugins, credentials, or domains} through the Claude Tag API is not enabled for this organization
```

The code means the organization isn't enabled to run Claude's sessions in the cloud. As a result it can't add repositories or plugins, and it can't add or update credentials or domain entries either. The developer should ask the Anthropic account team what the organization can change.

The Claude Tag API is in beta under the header `anthropic-beta: experimental-claude-tag-2026-10-21` and is available only to Claude Enterprise organizations.